**Reviewing a hand-rolled Claude stream parser before we add token estimates. Any edge case to look for?**

*It appends every thinking delta to the open block's `thinking` string.*

Look at redacted blocks. A `redacted_thinking` block holds reasoning redacted for safety as encrypted data, arrives whole in `content_block_start`, and has no text field. Once you send the `thinking-token-count-2026-05-13` beta header, `thinking_delta` events carrying `estimated_tokens` can follow inside such a block. A parser that assumes there's a string to append to has nowhere to put the delta. Check the block type first, as in this Python:

```python
if delta["type"] == "thinking_delta":
    total += delta.get("estimated_tokens") or 0
    if block["type"] == "thinking":
        block["thinking"] += delta["thinking"]
```

The redacted block stays unchanged, ready to send back like any thinking block.